**Path limits do not cover shell commands**

A brewery analyzes fermentation logs with Claude Managed Agents (beta), running a Python SDK worker for a self-hosted environment on a shared office server. The developer marked the raw-log folder as not editable, then noticed that a shell command had changed a file there anyway. She had assumed the folder settings fenced in everything.

Those settings belong to `AgentToolContext`, the execution context for tool calls. The working directory and `allowed_roots` determine what the file tools (`read`, `write`, `edit`, `glob`, `grep`) can reach, and `read_only_roots` makes `write` and `edit` refuse paths. This confinement is a guardrail for the file tools only. It is not a sandbox, and it does not constrain `bash`.

Isolation for shell commands therefore has to come from where the worker runs. One supported layout launches a sandbox per session, with `ant beta:worker run` as its entrypoint.